**Backgrounded my Claude Code session mid-workflow and now it says `could not be resumed`. What do I do?**

Ask Claude to relaunch the workflow. A dynamic workflow that is running when you background a Claude Code session doesn't carry over the way background shell commands do. The run continues only when Claude relaunches it inside the background session, and Claude Code can ask you to approve that relaunch before it happens.

The `could not be resumed` notice appears in the session's conversation when the workflow hasn't continued. Open the session from agent view (`claude agents`, a research-preview screen for background sessions) and request the relaunch. Any of the workflow's subagents that were still running when you backgrounded will start over and spend their tokens again.